**Q: I'm new to Cowork and found the Common Room plugin in the anthropics/knowledge-work-plugins repository. What do I have to do to get it running?**

Setup for this partner-built plugin has three steps. First, make sure the Common Room MCP server (`mcp.commonroom.io/mcp`) is connected and authenticated in your Cowork settings, since it is the primary data source for everything the plugin does. Second, you can connect a calendar MCP server for automatic meeting lookup in call prep and weekly briefings, though this step is optional. Third, install the plugin itself. After installation, all of its skills and commands are available immediately. That covers the ten skills, such as `account-research` and `call-prep`, and the two commands, `/generate-account-plan <company>` and `/weekly-brief [date range]`.